**Claude apps gateway certificate checks and MCP log redaction**

Claude apps gateway sign-in and token refresh requests began verifying the gateway's pinned TLS certificate in Claude Code 2.1.257 (September 1, 2026). The managed settings fetch already performed that verification. In the same release, MCP (Model Context Protocol) connection and OAuth debug and error logs were improved so that credentials carried in a server's URL or in its request headers were redacted.